Several agents translating one codebase could each settle the same question in a different way. For the migration of the Python package toml 0.10.2 to TypeScript, any such question had to be answered in a single document, which agents were to read in full before coding and could not edit while a loop was running. Proposed amendments waited in a queue until the human or orchestrator applied them at a gate. This principle is the META-RULE of `examples/run1-toml/RULEBOOK.md` in anthropics/code-migration-kit-with-claude-code.